**Custom tier** is the text of the badge on the Claude Console's Rate limits page for Claude Models on Google Cloud (Anthropic managed). Every organization on this offering sees the same wording, no matter which usage tier it is on. An organization on Start, Build, or Scale therefore can't work out its tier from that badge at `platform.claude.com/spending/rate-limits`.